**Is "Continue with Claude" only offered from the Connectors Directory page?**

The directory listing is one entry point among several. For a connector that offers sign-in with Claude, the **How do you want to sign in?** dialog box appears when a person adds the connector from places such as these:

- Your listing in the Connectors Directory
- A connector suggestion in a chat, in Cowork, or on the **Code** tab
- A plugin that includes your listing's server address

The app and plan still decide whether it shows. Claude displays it on claude.ai and in Claude Desktop, never in the Claude mobile apps, and on Enterprise plans only on the connector's test page. The option is in beta for remote connectors with a Verified listing.